Marta runs a small travel agency and keeps claude.ai open all day for itineraries. A friend told her to look for a footer link to adjust data sharing, but that advice was about anthropic.com, and Marta wants the option in the place where she actually works.

On claude.ai the path starts from the overflow menu. She opens it and clicks "Settings > Help > Your privacy choices". This lets a claude.ai user control how and when their personal data is shared or used.

Her friend's route, "Terms and policies > Privacy choices", belongs to the footer of Anthropic's main website. Whichever route Marta takes, Necessary cookies cannot be refused, because they provide basic functionality of Anthropic's Services such as authentication, site preferences and security. Analytics and Marketing cookies are not necessary to deliver the Services.